**Self-test: five claims about Claude fast mode, true or false**

Fast mode gives supported Claude models up to 2.5x higher output tokens per second at premium pricing. Judge each claim before reading the answer.

**1. "Claude Opus 5.6 has fast mode on the Claude API."**
False. For Claude Opus 5.6, fast mode is available on Claude Models on Google Cloud (Anthropic managed) and Claude Models on Google Cloud (Google managed). Neither the Claude API nor Microsoft Foundry lists it.

**2. "On Microsoft Foundry, `speed: "fast"` switches fast mode on."**
False. Foundry gives fast mode separate model IDs ending in `-fast`, such as `claude-fable-5-2-fast`. The request goes to a deployment of that model with `speed` left out.

**3. "Using fast mode on Claude Opus 5 starts with a conversation with an account manager."**
True. Fast mode on Claude Opus 5 is a research preview, access comes by contacting your account manager, and it is listed only for the Claude API, through the Messages API and Managed Agents.

**4. "Turning on fast mode removes a request from zero data retention."**
False. Zero data retention (ZDR) applies whatever the speed setting, since fast mode is the same Messages API endpoint with faster inference. The eligibility carries a condition: restrictions apply to Covered Models.

**5. "Fast mode is eligible for HIPAA readiness."**
True. The applicable endpoint, for HIPAA as for ZDR, is `/v1/messages` with `speed: "fast"`.